A budget alarm at a ceramics manufacturer on Claude Enterprise is meant to fire when Claude Tag spending passes a threshold. Since the job moved off the legacy reports it has stayed silent, although the raw response plainly contains rows.

The spelling changed. Legacy Claude Enterprise reports label Claude Tag usage `product: "claude-tag"` with a hyphen. Responses from the Usage and Cost Analytics API (beta) use `product: "claude_tag"` with an underscore. The `products[]` request filter accepts either spelling, which explains why data still arrived. The comparison on the response is what needs fixing, as in this Python version:

```python
rows = client.beta.organization.analytics.cost.list(
    starting_at="2026-09-01T00:00:00Z",
    ending_at="2026-10-01T00:00:00Z",
    group_by=["product"],
    limit=100,
)

for row in rows:
    if row.group.product == "claude_tag":
        print(row.cost.amount)
```

History saved from the legacy reports holds the hyphenated value, so joins against it should normalize one side.